Perpetuity growth and exit multiple are the two methods for calculating terminal value in one of the custom skills in Anthropic's claude-cookbooks repository. That calculation belongs to a discounted cash flow (DCF) capability whose results are an enterprise valuation and an equity valuation. Determining the weighted average cost of capital (WACC) and modeling multiple growth scenarios are part of the same capability. The skill that provides it is named `creating-financial-models`.